While cleaning up a team wiki, Ingrid finds a deployment page that describes servers retired last year. A teammate argues for leaving it alone, since some instructions must be better than none. She wants a clear position to cite.

The `documentation` skill in Anthropic's Engineering plugin takes the opposite view from her teammate. Its fourth principle is "keep it current", and the reason it gives is "Outdated docs are worse than no docs". By the skill's reasoning, the stale deployment page leaves the team worse off than an empty one would, so leaving it untouched is the wrong choice. The principle tells Ingrid to bring the page in line with how deployment works today. Upkeep is part of the skill's stated job, which is to both write and maintain technical documentation.